**`BetaManagedAgentsAgentEvaluatedPermission`**

`BetaManagedAgentsAgentEvaluatedPermission` is a string type in the session Events API of the beta Claude Managed Agents API. It represents an evaluated permission and takes one of exactly three values, each written as a lowercase word: `"allow"`, `"ask"` or `"deny"`. Its definition is a union of those three string literals.

```
BetaManagedAgentsAgentEvaluatedPermission = "allow" or "ask" or "deny"
```